**Google Cloud token exchange refusals in Claude Tag**

The Google Cloud token exchange is the step where Claude Tag's federated agent access presents Claude's identity token to Google, followed by service account impersonation if you named a service account. When Google refuses either step, Claude reports `injection failed` with HTTP 502, and the message doesn't identify the failing check. Three causes are possible: the workload identity pool's provider or attribute condition rejects the token, the federated identity can't act as the named service account, or a VPC Service Controls perimeter blocked the request.